What a restaurant-supply ordering agent knows about each vendor is spread over hundreds of short, overlapping notes. The developer considered a script that merges them in place, but worries about damaging the only copy.

Claude Managed Agents offers a dreaming session for this job. It takes fragmented content from a memory store, the beta feature where agents keep notes across sessions, and consolidates it into a separate new output store. The original store isn't modified. Condensing this way is one means of staying under the limit of 10,000 memories per store.

Two steps remain after the dreaming session runs. First, the developer switches sessions over to the output store. Then the original is archived or deleted. Archiving leaves it read-only and closed to new sessions, with no unarchive. Deleting permanently removes it along with its memories and versions.